Building a content calendar, adapting one piece for several platforms, running a campaign, finding post ideas and producing variations on what went viral are all social-media tasks with skills behind them in one Claude plugin. Brand voice, analytics and audits get skills as well, and 5 audit agents come with them. The marketplace listing that describes this bundle belongs to Antwork.